**Q: I like to click through a setup flow first and clean up afterward. Is that safe for Enterprise Frontier Safeguards?**

Not entirely. During setup of Enterprise Frontier Safeguards (EFS, in beta) in the Verification Portal, Anthropic's site for applying to programs, you can't undo some choices yourself. Examples include:

- Linking another of your company's organizations
- Selecting **Customer use** when asked how an organization is used
- Accepting the terms

Treat each of these as a real decision, since reversing it is out of your hands. If you were approved through a software vendor's link, read what getting access changes before you start, and check the setup guide's definitions of internal use and customer use before answering.